**Isn't the tool input Claude's own text? Why escape it before display?** *I understand distrusting page content, but my approval screen only prints the URL and arguments.*

Both values can carry text that came from the page. So when a `confirm` callable in Claude's browser toolset (beta, Python and TypeScript SDKs) asks a person, it should first escape every character outside printable ASCII in the URL and in the input. Python's JSON encoder handles it:

```python
json.dumps(value, ensure_ascii=True, indent=2)
```

In TypeScript, stringify the value and then rewrite the remaining characters as `\uXXXX` escapes:

```typescript
JSON.stringify(value, null, 2).replace(
  /[^\n\x20-\x7e]/g,
  (match) => `\\u${match.charCodeAt(0).toString(16).padStart(4, "0")}`
);
```

The pattern leaves newlines and the range `\x20` to `\x7e` untouched. Apply it to the URL as well as to the input.